Claude's effort parameter, which the Messages API accepts as `output_config.effort` to control token spending, changes how much Claude says while it uses tools. With supported models such as Claude Sonnet 5 or Claude Opus 5.5, a lower level tends to send Claude straight into action without a preamble, followed by a terse confirmation once the work is complete. A higher level might have Claude explain its plan before it acts, give a detailed summary of what it changed, and include more comprehensive comments in the code it writes.